The error type `authentication_error`, returned by the Claude API with HTTP status 401, can mean that the request carried an expired Developer API key. A Developer API key is the secret created in the Claude Console and sent with every request, and its expiration is chosen when it is made. If expiry is the cause, create a new key and send that one instead. The old key can't be switched back on, and the only action still available for it is deletion.